Earlier Claude Opus versions each keep a model ID of their own on the Claude API. Claude Opus 5.5 is `claude-opus-5-5`, and Claude Opus 5 is `claude-opus-5`. In the 4 series, Claude Opus 4.8 is `claude-opus-4-8`, Claude Opus 4.7 is `claude-opus-4-7`, and Claude Opus 4.6 is `claude-opus-4-6`. These IDs apply when a request names that exact version.